**Glossary: fields in a Rate Limits API response**

These terms appear in responses from the Rate Limits API, the part of the Claude Platform Admin API that reports configured rate limits.

**Rate limit group.** The thing that one response entry describes. Model limits are grouped, so several model versions share one set of limits. The remaining groups cover the Message Batches API and the web search tool.

**`group`.** An object found on every entry. It always contains `type` and `id`.

**`group.type`.** The kind of group, taken from the `group_type` values. `model_group` is one of them.

**`group_type`.** A query parameter that narrows the list to a single group type.

**`group.id`.** An opaque identifier that begins with `rlg_`.

**`group.display_name`.** Anthropic's current label for the group, such as `Claude Sonnet 4.x`. It exists only on `model_group` entries, is meant for display, and might change.

**`models`.** On a `model_group` entry, all the model IDs and aliases that count against the group's limits. Search it to find the group that a model string belongs to. It is `null` on every other group type.

**`limits`.** A list of `{type, value}` pairs, where `type` identifies the limiter and `value` is the configured limit:

```json
{ "type": "requests_per_minute", "value": 4000 }
```

Other limiter types include `input_tokens_per_minute` and `output_tokens_per_minute`.

**`source`.** A field on each limit value from the workspace endpoint that tells where `value` came from. `{"type": "workspace"}` marks an override stored on the workspace, and `{"type": "organization"}` marks a value inherited from the organization.

**`include_inherited`.** Pass `include_inherited=true` to the workspace endpoint to see inherited values. Without it, only overrides come back, and `source.type` is always `workspace`.